# Rule tiers in the Claude Code auto mode classifier

In auto mode, Claude Code passes tool calls to a classifier that blocks what it judges irreversible, destructive, or aimed outside your environment. Three settings fields extend its built-in rules, provided each list includes the literal string `"$defaults"`. All three hold arrays of prose descriptions, which the classifier reads as natural-language rules rather than tool patterns.

- `autoMode.hard_deny` lists actions to block even when the user asks for them.
- `autoMode.soft_deny` lists destructive actions that user intent can clear.
- `autoMode.allow` lists exceptions to the soft block rules.

A hard block based on a tool pattern belongs in a separate mechanism, `permissions.deny`, which runs before the classifier.

## Order of evaluation

The classifier resolves conflicts in four tiers:

1. `hard_deny` blocks first. Neither user intent nor an `allow` exception changes the outcome.
2. `soft_deny` blocks next, but these blocks can be overridden.
3. `allow` rules override the `soft_deny` rules they match.
4. Explicit user intent overrides whatever soft blocks remain.

An `allow` entry can therefore never reopen something covered by `hard_deny`, while a `soft_deny` match has two ways out: a configured exception or a sufficiently specific request.

## What counts as explicit intent

The fourth tier has a narrow definition. The user's message must directly and specifically describe the exact action Claude is about to take. A broad instruction does not qualify. Telling Claude to "clean up the repo" gives no authorization to force-push, whereas "force-push this branch" names the action and does authorize it.